While reviewing a second-grade math page, an instructional coach wonders which problems deserve writing help. The page has a sum to compute, a picture to draw, and a prompt asking students to explain why their equation works.

The output contract of the `k12-lesson-plan-creation` skill, from the anthropics/k12-teacher-skills repository for Claude for Teachers, answers by task. A sentence support (a starter or a fill-in frame) goes on the specific task whose writing move is hardest, including the explain-why beside a math equation. It is never one bank copied across problems. K-2 students and multilingual learners get a support on every task that asks for composed sentences, so these second graders get one on the explanation. Tasks that take only a number, a single word, or a drawing need none, so the sum and the picture go without.